The `Stop` hook in the example Claude Code config of Anthropic's repository anthropics/cwc-long-running-agents commits tracked changes at session end. The project's CLAUDE.md does not leave committing to the hook alone. Under the heading "Commit often", it tells Claude to also `git add` new files and to commit on its own at meaningful checkpoints, using descriptive messages.